Before installing anything, an attendee of Anthropic's Picking the Right Model workshop who plans to use the fallback benchmark needs `git`, an `ANTHROPIC_API_KEY` and a suitable Python. Only versions 3.12 and 3.13 qualify, because `pyproject.toml` sets that as a hard requirement, and running `python3 --version` shows which version is present. These three items are the prerequisites that the workshop's guide lists for tau2-bench, Sierra's τ-bench repository.